So that a board reads a marketing or sales rate correctly, the rate should rest on the base that the channel can really reach, and the report should state that base alongside the company total. The total may be shown for context, but a skill measuring something narrower must keep it out of the ratio. Return on spend, conversion, revenue per channel and share of product all fall under this rule, which is set out in the chain-seams guide (`shared/chain-seams.md`) of Anthropic's Small Business plugin.